From an 18-minute median (P50) down to 6 minutes: that is the drop in his team's CI time that Boris Cherny recalled on Office Hours with Ramp, prefacing the figures with "I think." The gains came from continued profiling and optimizing. After each change landed, the model waited a day, having scheduled its own next run with a routine so it could get real production data, and this cycle went on for days before ending with a chart. Cherny attributed the work to Fable using a dynamic workflow, in which Claude orchestrates subagents.